**The comment rule in the anthropic-sdk-php REVIEW.md**

`REVIEW.md`, the code review instructions in the anthropics/anthropic-sdk-php GitHub repository, includes a rule about code comments in the Anthropic SDK for PHP. Reviewers report two kinds of comment as "Important", alongside functional bugs. The first is a comment that restates the code. The second is a comment that runs past three lines on a symbol that is not public.